**Restricting Claude Mobile apps for a subset of people**

On Enterprise plans, a person whose role is set to Custom on the Members page has only the access their custom roles give. A mobile app restriction reaches that person through a group that they belong to and that has a restricting custom role assigned. Before saving such a role, remove unwanted access, because new roles begin with every capability, connector, and model the organization allows, and access from several custom roles adds up. The role is created or opened in Organization settings > Roles, where the restriction option is selected on the Restrictions tab, followed by "Save."